The `scribe` skill in the partner-built Zoom plugin (anthropics/knowledge-work-plugins) says that Zoom-managed recordings can be re-transcribed with Zoom AI Services Scribe after they have been exported to your own storage. For stored Zoom recordings the skill does not work alone: it chains, meaning it is used together with, the plugin's `rest-api` skill. Its chaining entry reads:

```
Stored Zoom recordings -> [../rest-api/SKILL.md] + `scribe`
```